**So far I only pass the agent and the environment when starting a Claude Managed Agents session. Does the TypeScript create call take anything else?**

It does. Alongside `agent` and `environment_id`, `client.beta.sessions.create` accepts `async_tools: { type: "enabled" }`, a `title` string and a `resources` array, which is where something like a GitHub repository is attached:

```typescript
const session = await client.beta.sessions.create({
  agent: { type: "agent", id: agent.id, version: agent.version },
  environment_id: environment.id,
  async_tools: { type: "enabled" },
  title: "Code review session",
  resources: [
    {
      type: "github_repository",
      url: "https://github.com/owner/repo",
      mount_path: "/workspace/repo",
      authorization_token: process.env.GITHUB_TOKEN,
      checkout: { type: "branch", name: "main" },
    },
  ],
});
```

The agent must already exist, since the session refers to it by ID. Its `model`, `system` and `tools` are set on the agent object, and a session can override them for itself only through the `agent_with_overrides` form of `agent`.